**Q: I'm reviewing an MCP client that exposes roots. Which security rules are mandatory rather than just recommended?**

Four rules are at MUST level for Model Context Protocol (MCP) clients that expose roots, meaning the filesystem directories and files a client reports to servers as relevant. Such a client MUST:

- only expose roots with appropriate permissions,
- validate all root URIs to prevent path traversal,
- implement proper access controls,
- monitor root accessibility.

Access controls deserve attention in your review because roots themselves are only informational guidance, and MCP does not enforce that servers stay within them. It is also worth flagging that Roots is deprecated as of protocol version `2026-07-28`, and existing implementations SHOULD migrate to tool parameters, resource URIs, or server configuration.